**Q: Claude Tag error: "This credential was added for one place only". I'm trying to give a second channel the same service. Fix?**

That credential can't be reassigned. When **Assign access** on a Claude Tag connector's page refuses a credential with this message, the credential stays where it is. To use the service in the second channel, connect the service again there.

Go to **Organization settings > Claude Tag**, select the **Channels** tab under **Claude's access**, and open the channel's page. Click **Add** under **Claude's access** and select **Connector**. On the dialog's **Connectors** tab, select the service under **Connect new**, where a service Claude already holds a credential for shows **Connect a different** *service* **credential** under its name. Click **Continue**, enter the credential from the service's dedicated account, and click **Connect**.